**Q: I've drafted an Agent Skills integration in C# around `client.Beta.Messages` and Beta-prefixed classes. Before I go further, is that the right shape, start to finish?**

Move it to the regular path, because Agent Skills are non-beta in the Claude API C# SDK and run on `client.Messages.*`. The request combines two pieces. One is the code execution tool, `CodeExecutionTool20260521`. The other is a `ContainerParams` object whose `Skills` list holds `SkillParams` entries:

```csharp
new ContainerParams
{
    Skills = [new SkillParams { ... }]
}
```

Reading the file that a skill produced takes two calls. First pass its id to `client.Files.Download(fileId)`, and then call `ReadAsStream()` on the response from that download to get the contents. The Files API types live in `Anthropic.Models.Files`.